**`/plan` with a sidebar doesn't change the permission mode in Claude Code**

In a Claude Code session where `/plan` opens a sidebar, running `/plan` leaves you in your current permission mode. The same holds when you ask for a plan or for plan mode in the terminal. As a result, Claude can take any action that your current mode allows while it plans, and that includes edits. The sidebar exists in v2.1.346 or later, for sessions that start in fullscreen mode in a terminal at least 110 columns wide.